**Q: I keep seeing "Sankey Diagram Maker" mentioned alongside Claude. What is it, and who's behind it?**

Sankey Diagram Maker is a plugin listed in the Claude marketplace on claude.com, and Pagespool is its maker. Its job is to show where something comes from and where it goes. It does this with a Sankey diagram, a kind of chart in which each flow is drawn as a band that is as wide as its amount. A large amount gets a wide band and a small amount gets a narrow one, so the relative sizes of the flows can be compared by eye.